**Separating Claude Code projects from Chat and Cowork projects**

An analyst at a Claude Enterprise organization may want only the projects that bill under `claude_code`, or a breakdown of `claude_code` against `chat_cowork_unified` (Chat and Cowork unified). The query parameters of Get Project Usage (`GET /v1/organizations/analytics/projects`, a beta Claude API endpoint needing the `read:analytics` scope) do not offer this. Neither `filter[]` nor `group_by[]` accepts the billing product as a dimension, and the API answers unsupported dimensions with a 400. The information arrives only as the optional `product` field on returned rows, which the caller's own code can read.